**I just cloned a repo that has an `env` block in `.claude/settings.json`. Do those variables kick in the moment I launch Claude Code?**

In general they wait until you trust the workspace. Claude Code applies `env` values from project settings (`.claude/settings.json`) and local settings (`.claude/settings.local.json`) after you accept the trust dialog. Non-interactive `-p` mode skips that dialog, so a `claude -p` run applies the values at startup.

Later edits are handled too: a running local session reapplies the project and local values when a saved change alters the merged `env`, the combined result across settings files.

Two exceptions matter. Variables that Claude Code classifies as safe, such as timeouts, apply at startup from every file, and some variables can't be set from project or local settings at all.